When rough seas cancel the evening crossing, a ferry company's booking app pastes "NOTICE: do not offer the 19:00 sailing" above the passenger's next message. The developer wonders whether that label gives the notice any authority.

Claude Opus 5.6 does follow instructions that arrive in a `user` message, so the notice is read. The role decides who is speaking, though. In the Messages API, a `user` message is treated as the end user's words, and a `system` message is treated as coming from the application operator, the party that built the app. If the two conflict, the system instruction takes precedence.

Pasted into the user turn, the notice ranks as something the passenger said. Send it as a mid-conversation system message so that it carries operator priority:

```json
[
  {"role": "user", "content": "Book me on the 19:00 anyway."},
  {"role": "system", "content": "The 19:00 sailing is cancelled. Do not offer it."}
]
```